**Our Windows app needs to connect conference-room systems and phone callers to Zoom meetings, and also control the SDK's own window. Which Meeting SDK getters cover that?**

Call them all on `IMeetingService`. H.323/SIP, used for room system integration, is reached with `GetH323Helper()`, and phone dial-in and dial-out with `GetMeetingPhoneHelper()`. UI control, which covers the SDK's window and toolbar customization, comes from `GetUIController()`. Remote control of shared content is also available, through `GetMeetingRemoteController()`. The Zoom plugin's guide in Anthropic's knowledge-work-plugins repository lists all four as Windows-only features of the Zoom Meeting SDK, so they suit a Windows app but aren't available on other platforms.